A shorter window, a narrower scope, or leaving the price alone: where one of these fits, the merchant agent in Anthropic's commerce-agents repository is meant to offer it ahead of a cut. Any move it does propose should be the smallest that plausibly achieves what the operator said they want, whether clearing a slow line, lifting margin, holding volume or filling particular dates. The likely result is framed as an expectation, based on pace figures or the `demand_signal` field. These instructions to Claude come from the pricing-promotions skill.